# The Claude web search tool in three layers

Each version of the web search tool on Claude Platform builds on the one before it, and the `type` string in the Messages API `tools` entry picks the layer.

**Layer one: `web_search_20250305`.** This is basic search. Whatever the search returns goes into Claude's context window in full, and much of that text can have nothing to do with the question. There is no filtering step.

**Layer two: `web_search_20260209`.** This version brought in dynamic filtering. Claude writes code, runs it against the results, and lets only the relevant material through to the context window. Requests that search heavily consume fewer tokens as a result. The feature is available with Claude 4.6 and later models and with Claude Mythos Preview.

**Layer three: `web_search_20260318`.** The latest version retains dynamic filtering and adds control over response inclusion, aimed at agentic workflows.

## What the upper layers change about data retention

Web search is eligible for Zero Data Retention (ZDR), with restrictions for Covered Models. The second and third layers carry an exception: in their default configuration they are not eligible for Legacy ZDR, EFS ZDR or HIPAA readiness, and dynamic filtering is the cause.

Filtering can be disabled without dropping back to the first layer. The `allowed_callers` field states who invokes the search, and the value `"direct"` has Claude call it without going through code execution:

```json
{
  "type": "web_search_20260318",
  "name": "web_search",
  "allowed_callers": ["direct"]
}
```

With that setting the results are no longer filtered by code before Claude reads them.